**Q: IT disabled local Code sessions in Claude Desktop. Can't I just SSH back into my own laptop? And what about my old sessions?**

That workaround doesn't work. With the managed setting `disableDesktopLocalSessions` set to `true` (Claude Desktop v1.37937.0 or later), the desktop app refuses to start or resume a session on the device, and this includes an SSH connection that leads back to the same machine.

Your existing local sessions stay in the list, but they can't continue. Two kinds of session are unaffected: SSH sessions to other hosts and cloud sessions. The key applies to the desktop app only, since the Claude Code terminal CLI ignores it.